**What early finishers do in a differentiated social studies lesson**

Students who finish early need a task aligned to the standard, not busywork: one more source to analyze, a link to a current event, or a "so what?" extension question. Describing it in the teacher plan is not enough and counts as a failure if it goes no further; the student-facing text has to be printed on all three tier worksheets. Anthropic's `k12-lesson-differentiation` skill calls this the anchor activity under rule R5 of its social studies reference and stores the text in `shared.anchor_activity`.